**Reading `content_scan` without knowing whether scanning is enabled**

The `content_scan` object on a plugin version in the Plugins API reports the result of the scan of that version's files. Neither that object nor any other field of the API says whether content scanning is switched on. Unless you know that it is off, handle any result other than `pass` or `warn` as a block. With scanning off, a scan normally blocks nothing and the version can go ahead, but the stored result starts to count once someone turns scanning on.